**Missing or misspelled `modules` key in a Claude Code mod**

A Claude Code mod whose `hooks/hooks.json` lacks the `modules` key, or spells it wrong, doesn't load: no command, drawing or change in behavior appears. The fix is to put `"modules": ["./register.js"]` in that file. This mistake is easy to miss because validation still succeeds. The sign to look for is a passing `claude plugin validate` run that prints no `hooks` line.